**Q: Say a Claude Fable 5.1 conversation produced thinking blocks A, B, C, D, E. Which subsets can I send back?**

Send any unbroken run in the original order. Under preserved thinking, the Claude API accepts replayed turns whose kept `thinking` blocks form one contiguous window of the original sequence.

- C, D, E works, because only the front was trimmed.
- A, B, C works, because only the back was trimmed.
- B, C, D works, with both ends trimmed.
- A, B, D, E breaks: C is missing from the middle, and D, the block after the gap, fails.
- A, C, B breaks too, because reordering is rejected.

This freedom covers the thinking blocks only. The `system` prompt, `tools` and the rest of the messages must still match what you sent earlier.